Site managers order cement and rebar through a construction assistant. When a streamed tool call arrives as unparseable JSON, the assistant dies. The developer tried telling Claude about the error in a tool result and found no ID to attach it to.

With the Claude TypeScript SDK's beta tool runner in streaming mode, such JSON rejects the `for await` loop. The `tool_use` block never completed, so no `tool_use_id` exists to answer with `is_error`. The turn is re-issued instead, on a new runner, since a consumed one cannot be iterated again:

```typescript
for (let attempt = 0; ; attempt++) {
  try {
    for await (const messageStream of runner) {
      const message = await messageStream.finalMessage();
      attempt = 0; // cap counts consecutive failures
      // check message.stop_reason here
    }
    break;
  } catch (err) {
    if (err instanceof Anthropic.APIError || attempt >= 2) throw err;
    runner = client.beta.messages.toolRunner({ ...runner.params });
  }
}
```

API errors are rethrown. `runner.params` holds the conversation so far, so completed orders are not re-run.